**Vetoing a change before its eval run**

Some developers want to see every proposed edit to their Claude-powered app before an eval pass is run on it. The `/claude-api hillclimb` loop can hold each round until the user has read the diff with its single-line rationale and approved it. A rejected proposal still leaves a trace: it is treated as a reverted round, and `change.md` keeps the user's stated reason. The setting that turns on this per-round approval is `approve_each_round`.